Weaknesses in cryptographic algorithms were among the security findings that Anthropic reported in 2026. The company said its own researchers had found them while working with one of its models, and it published the result on July 28, 2026 under the title "Discovering cryptographic weaknesses with Claude." The model that the researchers used was Claude Mythos Preview.